A board member at a retailer listens to a pitch for new security spending and asks whether attacks helped along by AI are something to plan for in a few years. The company's code, she points out, has passed scanners and human review for a long time.

Anthropic took a position on this question in "Zero Trust for AI agents," published May 27, 2026. Writing about AI-accelerated offense, the article states: "This is not a future concern." Anthropic's reason is that models can already find serious vulnerabilities that traditional tooling and human reviewers have missed for years. On that argument, the clean history the board member cites does not show that the code is free of serious flaws, because those are the very checks that Anthropic says have overlooked them.